**Spelling out EKS federation credentials in Python**

Some developers want the federation settings visible where the Claude API client is built. On EKS, the Python SDK supports this with two imports from `anthropic`: one object reads the projected token file, such as `/var/run/secrets/anthropic.com/token`, and the other bundles it with four IDs. They are `IdentityTokenFile` and `WorkloadIdentityCredentials`. No exchange or refresh code is needed, since the SDK performs both.

```python
import os

import anthropic
from anthropic import IdentityTokenFile, WorkloadIdentityCredentials

client = anthropic.Anthropic(
    credentials=WorkloadIdentityCredentials(
        identity_token_provider=IdentityTokenFile(
            os.environ["ANTHROPIC_IDENTITY_TOKEN_FILE"]
        ),
        federation_rule_id=os.environ["ANTHROPIC_FEDERATION_RULE_ID"],
        organization_id=os.environ["ANTHROPIC_ORGANIZATION_ID"],
        service_account_id=os.environ["ANTHROPIC_SERVICE_ACCOUNT_ID"],
        workspace_id=os.environ.get("ANTHROPIC_WORKSPACE_ID"),
    ),
)

message = client.messages.create(
    model="claude-opus-5-6",
    max_tokens=1024,
    messages=[{"role": "user", "content": "Hello from EKS"}],
)
```